Getting an answer out of one's own product data can start with a question in plain language. When the data is kept in Productboard, where teams capture feedback, plan features and initiatives, and write specs, Claude answers from that data, within what the user is able to see. The claim comes from the listing for the Productboard connector in the Claude marketplace.